While reading response logs for a film-script breakdown tool, an assistant developer spots `thinking_mismatch_allowed` on requests that all succeeded. The tool renumbers scenes in earlier messages whenever the script is revised, and the developer wonders whether the label is worth a ticket.

It is. Preserved thinking on the Claude API runs a prefix check on each replayed `thinking` block to see whether the conversation before it is unchanged. `thinking_mismatch_allowed` indicates that the check was only recorded, which can happen when `prefix_mismatch_behavior` is unset. It offers no guarantee: a later request can get a 400 instead, and defaults differ by model and by surface.

Stop rewriting the earlier messages and append the new numbering. Set `prefix_mismatch_behavior` explicitly as well, to `"error"` or to `"drop_block"` (which needs `adaptive` thinking), and keep monitoring the entries or the 400s.